**Q: Any real numbers on starting Claude Opus 5.5 at low effort and escalating only the failed tasks? I suspect the wasted first attempts eat the savings.**

Anthropic's figures already count those wasted attempts. Effort controls how much the model thinks, calls tools, and verifies its work. For Claude Opus 5.5 on a subset of the SWE-bench Pro coding benchmark, where tests check each result:

| Policy | Tasks solved | Cost per task |
| --- | --- | --- |
| `low`, failures re-run at `high` | About 97% | About $0.17 USD |
| `medium`, failures re-run at `high` | About 97% | About $0.24 USD |
| Everything at `high` | 95.3% | $0.29 USD |

Only 13% of tasks failed at `low`, so few needed a second run. Starting at `low` gave a slightly higher pass rate than all-`high`, for a little over half the cost.